**May I paste exact Compliance API error text into our on-call runbook?**

*A teammate says messages can change and so shouldn't be written down anywhere.*

Your teammate is half right. Claude Compliance API messages are stable enough to copy into a runbook, where a person will recognize "Compliance API is not enabled for this organization" even after a small edit. They might be reworded over time, however, so software shouldn't depend on the `message` string. Error-handling code should match on the HTTP status code and `error.type`, which belong to the API contract. The narrow exception is a few responses sharing both values: use `error.details.error_code` when it exists, and the message only when it doesn't.